**Q: We moved to Claude Platform on AWS. I figured the model lookup would be the same curl with my bearer key. What has to change?**

The path `/v1/models/$MODEL_ID` and the `anthropic-version` header stay, but the host and authentication differ. On Claude Platform on AWS, a Get a Model request goes to an AWS regional host, is signed with AWS SigV4 using your AWS credentials, and sends a workspace ID header:

```bash
curl https://aws-external-anthropic.$AWS_REGION.api.aws/v1/models/$MODEL_ID \
    -H 'anthropic-version: 2026-10-21' \
    --aws-sigv4 "aws:amz:$AWS_REGION:aws-external-anthropic" \
    --user "$AWS_ACCESS_KEY_ID:$AWS_SECRET_ACCESS_KEY" \
    -H "x-amz-security-token: $AWS_SESSION_TOKEN" \
    -H "anthropic-workspace-id: $ANTHROPIC_AWS_WORKSPACE_ID"
```

The region appears in both the hostname and the `--aws-sigv4` value, and the session token travels in `x-amz-security-token`. `MODEL_ID` can be a model identifier or alias.